CodeRabbit is an AI-powered code review platform built on Claude, which it uses through the Claude Platform. The product analyzes code and gives feedback to development teams, with the aim of helping them ship higher quality code faster while keeping rigorous standards. Anthropic's case study of the company gives CodeRabbit's mission as accelerating software development by automating code review processes. The organizations covered by that mission range from open-source projects to Fortune 500 enterprises.